The help desk at an insurance brokerage reports that Claude's Microsoft 365 access on managed laptops fails with `AADSTS7000218`. The administrator, Dana, checks the app registration.

For the local Microsoft 365 connector in Claude Desktop on 3P, this error appears when **Allow public client flows** is set to No on the connector's Entra app: brokered silent token acquisition fails. Dana opens **Authentication**, finds the control on the **Settings** tab under **Web and SPA settings** (under **Advanced settings** on older portal versions), sets it to **Yes**, and selects **Save**.

She pairs that change with a safeguard. To prevent device-code phishing, she applies a tenant Conditional Access policy that blocks the device-code authentication flow, and she scopes it to All resources rather than to this one registration.